Getting 4,784 visual tokens (28×28-pixel patches) and a 2,576 px long edge for each image on the Claude API depends only on which model the request names. If the model is Claude 4.7 or later, those limits are already in effect, without a beta header or any client-side opt-in. A 2000x1500 px image, for instance, passes through such a model without being resized. The set of limits that these newer models share is called the high-resolution tier.